A newly promoted restaurant general manager wants a detailed model of costs and revenue for a second location. She has never had Claude produce a file before and is deciding whether to begin with that big project or something smaller.

Anthropic's advice for users of Claude's file creation feature, given in its September 9, 2025 announcement, is to start small. It recommends beginning with straightforward tasks like data cleaning or simple reports, then working up to complex projects like financial models once the user is comfortable with how Claude handles files. Her expansion model falls into the complex category. Following that advice, she would first ask Claude to clean up a sales export or write a short weekly report, see how it deals with those files, and take on the financial model afterward.